**Q: After I approve a plan in Claude Code, it's served its purpose, right? I figured I'd leave it in the session and only commit the code.**

Commit the plan too. Under Claude Academy's AI-native SDLC playbook, the plan you approve in Claude Code plan mode (the mode where Claude reads the codebase without editing it) is saved to the repository as `plan.md`. That file has two jobs afterward. It becomes part of the audit trail for the change, and the playbook's PR review play in Stage 5: Deploy compares the eventual diff with it. In the playbook's sequence, you commit `plan.md` first, then accept the plan and let Claude implement.